**Can I branch off a Claude Code session from my browser without stopping it?**

*I've got a Remote Control session running on my desktop and want to test a second approach while the first one carries on.*

Yes, use a fork. Remote Control lets claude.ai/code or the Claude mobile app drive a Claude Code session that runs on your own machine. Open that session at claude.ai/code and pick **Fork** from the session's menu. You can also fork from an earlier message in the transcript if you want to branch from that spot. The fork shows up as a new entry in your session list and picks up the conversation from the point you chose, while the original session keeps going. Your machine needs Claude Code v2.1.277 or later.